A night-shift inspector has counted the suspect castings at the machine but has not had time to walk to the warehouse. He doubts any are there and is tempted to write down zero and move on.

The claude-for-manufacturing plugin's contract for a nonconformance report (NCR) gives him a different way to say it. Each containment entry, which records one location where suspect parts may be, carries a required boolean called `checked`. Setting `checked: false` means the location was not verified, and that is a different statement from `qty: 0`.

The contract calls a location nobody has walked yet "the most dangerous kind of containment entry" and says it must not read as clear. His `finished_goods` entry therefore carries `checked: false`, so anyone reading the NCR, including the `root-cause-capa` skill that consumes it, can see that the warehouse is still unverified.